Two file edits that Claude can request need a safeguard in the application code that performs them. Writing over a file that already exists replaces its contents, so a backup is made first. Substituting a string is valid only when that string occurs exactly once, and zero matches or several matches produce an error. In the Claude API's text editor tool (`text_editor_20250728`), the first edit is the `create` command with `file_text`, and the second is the `str_replace` command with `old_str` and `new_str`.